`client.beta.agents.create()` is always the first step toward a Claude Managed Agents session in the TypeScript SDK, since a session needs an agent that already exists. Its return value feeds the `agent` field of `client.beta.sessions.create`, which accepts either of these:

```typescript
agent: agent.id
```

```typescript
agent: { type: "agent", id: agent.id, version: agent.version }
```

The short form is the bare ID, and the object form adds a `type` of `"agent"` and the agent's `version`.